**Test scores attached to the wrong test cases**

An evaluation script that zips its list of inputs with the lines of a Claude Message Batch results file can credit an answer to the wrong test case. The Message Batches API makes no promise that lines follow submission order; the result for `my-second-request` can precede the one for `my-first-request`. The dependable link between a result and the request behind it is the `custom_id` field, which should always be used for matching.